**Q: Unset config defaults to zero and transcripts now fail**

Our config loader fills missing integers with `0`, and that lands in `tool_result_max_bytes`. The Claude Compliance API rejects the call. What should the fallback be if I want the largest size allowed?

**A:** Use `-1`, which requests the server maximum. Both truncation parameters, `tool_use_input_max_bytes` and `tool_result_max_bytes`, accept either a positive byte count or `-1`, so `0` returns a 400 `invalid_request_error`. The local and remote session messages endpoints validate them identically:

```text
GET /v1/compliance/apps/sessions/local/{session_id}/messages?tool_result_max_bytes=-1
GET /v1/compliance/apps/sessions/remote/{session_id}/messages?tool_use_input_max_bytes=-1
```

Change the loader's fallback for both settings so that a zero never reaches the request.